Under pressure to speed up a legal research assistant built on the Claude API, Dana's first idea is to swap in a smaller model. Her test set still passes, so the change looks free.

That lever should come later. How much the model reasons (its effort setting) and which model does the reasoning set the application's intelligence ceiling, the hardest problem it can still handle. A lower effort or a smaller model may pass every task in an eval and still fail a harder request that shows up afterward.

Dana should first use the levers that leave the model alone: sending fewer input tokens, prompt caching, making fewer round trips, prompting for shorter answers, and structured outputs. Only then should she lower effort or change models. Fast mode is the exception among the model levers, because it serves the same Opus 5.5, just faster, at two times the standard price.